**Creating, fetching and updating organization plugins with the Anthropic Rust SDK**

*I assumed updating an organization plugin would be a PUT or PATCH. What does the Rust client really send, and how do create and get work?*

The update is a `POST`. On `client.organization().plugins()` in the Anthropic Rust SDK, three methods return a `Plugin` when awaited:

| Method | Endpoint |
| --- | --- |
| `create(PluginCreateParams)` | `POST /v1/organizations/plugins` |
| `retrieve(PluginRetrieveParams)` | `GET /v1/organizations/plugins/{plugin_id}` |
| `update(PluginUpdateParams)` | `POST /v1/organizations/plugins/{plugin_id}` |

Both `create` and `update` use `POST`, and the path tells them apart: creating posts to the plugins collection, while updating posts to the path that ends in `{plugin_id}`. Retrieving uses that same per-plugin path with `GET`.